"Do I have to write the paging loop myself?" asks a Python developer at an agricultural cooperative. Her onboarding portal shows new staff the company's Claude Enterprise plugin collections, with a detail view for whichever one they click.

She does not. In Anthropic's Python SDK, the Plugins API method `plugin_marketplaces.list` requests further pages on its own as the loop advances. For the detail view, `retrieve` takes one marketplace ID and calls `GET /v1/organizations/plugin_marketplaces/{marketplace_id}`.

```python
import anthropic

client = anthropic.Anthropic()

for item in client.organization.plugin_marketplaces.list(owner_type="organization"):
    print(f"{item.id}: {item.name}")

marketplace = client.organization.plugin_marketplaces.retrieve(
    "marketplace_01Lp8uM5qS1yG6tV3aW4kQ7r"
)
print(marketplace.name)
```

A marketplace is the API's term for such a collection, and `owner_type="organization"` leaves out members' personal ones. Both calls need an Enterprise Admin API key with the `read:plugins` scope, and the API exists for Claude Enterprise organizations only.